**One of our Rust services uses Claude through Microsoft Foundry, another through AWS, and a third might go to Google Cloud. Does Anthropic's Rust SDK cover that spread?**

It does. At its public beta launch on December 16, 2026, the Rust SDK worked with the Claude API and also with these platforms: Amazon Bedrock, Claude Platform on AWS, Microsoft Foundry, and Claude Models on Google Cloud in both the Anthropic managed and Google managed versions. That covers your Foundry service, either of the two AWS options, and either Google Cloud option. You install it with `cargo add anthropic`. Until version 1.0, minor releases can include breaking changes, so plan upgrades across the three services with that in mind.